Halfway through some sessions, a recruiting agent built on Claude Managed Agents stops scheduling interviews. Its developer has been printing messages to a terminal and wants a tool designed around agents rather than web servers.

Claude can export OpenTelemetry traces, and several partner platforms that receive them concentrate on agents. Braintrust is an active observability platform for agents, LangSmith is an agent engineering platform, and Raindrop provides agent monitoring and simulations. A trace follows a request through the system, with a span for each step, such as a model request or a tool use.

Managed Agents turns appear only with API tracing, so an Admin adds the chosen platform as a destination in the Claude Console or with the Admin API. Tools running in a self-hosted sandbox are captured by SDK tracing, which needs a registered tracer provider. Using both shows SDK and API spans in a single trace.